Fatima maintains an internal Ruby dashboard that shows her organization's Claude usage, spending caps and who holds which role. She would like to rely on stable, non-beta methods, and her role table still prints each role's `name`.

Version 2.4.0 of the Anthropic Ruby SDK, released on 2026-11-02, added generally available (GA) methods for analytics, spend limits and RBAC (role-based access control). Upgrading to 2.4.0 or later lets her dashboard call those methods for all three areas. The same release added `user_profile_id` to External Keys and Workspaces, which she can show if the dashboard lists either resource.

The role table needs a small edit too. Version 1.77.0, released on 2026-10-07, added `display_name` to RBAC roles and deprecated `name`. Fatima should read `display_name` for the role label instead of the deprecated `name`.